A product manager at a greeting card company asks for the point of no return before approving a rollback. The company's copywriting agents run on self-hosted Claude Managed Agents with Docker Compose, and she wants to know how late the team can call off a database restore.

The way back to the new release stays open until the databases are swapped, the step that gives the restored database the current database's name. Before then, the backup has only been loaded into a separate `_restored` database.

Backing out takes two commands, both in the terminal prepared for the restore. In the old Compose directory, where the restore is being run:

```bash
docker compose down
```

Then, in the new Compose directory:

```bash
docker compose up --build -d
```

The team schedules its go or no-go decision for the moment between the load and the swap.